# The Spring 2026 Releases of Anthropic.Aws for C#

Anthropic.Aws is the package of the Anthropic C# SDK that targets AWS. After a preparatory 0.2.0 release on 2026-04-01, three versions in May and June 2026 added authentication options, a platform client, and model and fallback support, in that order.

**Authentication came first.** On 2026-05-05, version 0.3.0 extended the client with three capabilities: Workload Identity Federation, interactive OAuth, and auth profiles.

**The platform client followed six days later.** Version 0.4.0, dated 2026-05-11, introduced an AWS client for Claude Platform on AWS. The authentication features are therefore older than the AWS client, and a project that reached 0.4.0 had already passed the release that brought them.

**Models and fallbacks arrived in June.** Version 0.5.0 (2026-06-09) carried two related features. At the API level, it added support for two models, `claude-mythos-5` and `claude-fable-5`, together with support for server-side fallbacks on refusal. At the client level, it added client-side fallbacks middleware.

The two kinds of fallback differ in where they run. A server-side fallback is handled on the API provider's side, whereas middleware is a component that runs within the client. The middleware in 0.5.0 was added for API providers that do not support server-side fallbacks.

| Version | Date | Addition |
|---|---|---|
| 0.3.0 | 2026-05-05 | Workload Identity Federation, interactive OAuth, auth profiles |
| 0.4.0 | 2026-05-11 | AWS client for Claude Platform on AWS |
| 0.5.0 | 2026-06-09 | `claude-mythos-5`, `claude-fable-5`, server-side fallbacks on refusal, client-side fallbacks middleware |